# Worked example: completing two arguments of an MCP prompt

Suppose a Model Context Protocol (MCP) server, following specification version 2026-07-28, offers a prompt named `code_review` with the arguments `language` and `framework`. The client asks for autocompletion suggestions with the `completion/complete` method.

**Step 1.** The user types `py` for the language. In the params, `ref` states what is being completed, and `argument` carries the argument's `name` and its current `value`:

```json
{
  "jsonrpc": "2.0",
  "id": 1,
  "method": "completion/complete",
  "params": {
    "ref": {"type": "ref/prompt", "name": "code_review"},
    "argument": {"name": "language", "value": "py"}
  }
}
```

This request is shortened. A real one MUST also include the required `_meta` fields; the `_meta` request metadata consists of `io.modelcontextprotocol/protocolVersion`, `io.modelcontextprotocol/clientInfo` and `io.modelcontextprotocol/clientCapabilities`.

**Step 2.** The server responds:

```json
{
  "jsonrpc": "2.0",
  "id": 1,
  "result": {
    "resultType": "complete",
    "completion": {
      "values": ["python", "pytorch", "pyside"],
      "total": 10,
      "hasMore": true
    }
  }
}
```

The suggestions are in `values`. The optional `total` reports ten matches overall, and the optional boolean `hasMore` signals that additional results exist beyond the three returned.

**Step 3.** The user picks `python` and types `fla` for the framework. Because the prompt has several arguments, the client should send the earlier choice in `context.arguments`, an optional mapping from already-resolved argument names to their values. The params, again without `_meta`, become:

```json
{
  "ref": {"type": "ref/prompt", "name": "code_review"},
  "argument": {"name": "framework", "value": "fla"},
  "context": {"arguments": {"language": "python"}}
}
```

The server's `completion` object now holds `"values": ["flask"]`, `"total": 1` and `"hasMore": false`.